`managed-agents-2026-04-01` is the beta header required for multiagent orchestration in Claude Managed Agents, the feature through which one agent coordinates other agents within a session. The feature is in beta on every model. It runs on the Claude API, Claude Platform on AWS, Claude Models on Google Cloud (Anthropic managed) and Amazon Bedrock. Bedrock support is narrower than the rest: an agent's `multiagent` block there takes only the `coordinator` type, and both the `multiagent_20261001` type and advisor models are unavailable.